**Why an edited prompt doesn't reach a resumed session**

An app built on the Claude Agent SDK edits its custom system prompt or its `append` text, returns to an existing session with `resume` or `continue`, and finds that Claude's next turn still runs on the old prompt. This is expected on Claude Code v2.1.265 and later. The prompt sent on the session's first request is kept and reused, and the edited version applies only once the session is compacted or a new session begins. Claude Code calls this default recording the system prompt.